Keisha administers benefits for a construction company. At any moment several employees are away: one caring for a newborn in California, another in New York, a third on military service. Each absence has dates fixed by law, and she fears noticing one too late.

The Employment Legal plugin in the Claude marketplace includes leave-tracker, an agent that runs weekly. It monitors open employee leaves that have hard legal deadlines. Its coverage includes FMLA, state equivalents such as CA CFRA and NY PFL, USERRA, and ADA leave as accommodation. The agent fires decision-point alerts, which fits the plugin's stated purpose of tracking leave deadlines before they are missed. For Keisha, this means that the open California, New York and military leaves are monitored on a weekly cycle, with alerts pointing to the decisions she has to make.